A logistics company builds an agent that reschedules freight pickups, and its platform team wants to run the agent server on infrastructure it already operates. One engineer looks for a download button and finds none. The product that fits is self-hosted Claude Managed Agents, and access to it is requested through the company's Anthropic account team. An engineer who belongs to a Claude Console organization that already has access can sign in at https://platform.claude.com and switch to that organization.

A deployment runs in one of two ways: on Kubernetes or on Docker Compose. The logistics team already runs a Kubernetes cluster, so it would take that route. The choice matters later, because upgrades differ by platform: Kubernetes deployments use Helm values files, while Docker Compose deployments use `.env` and `compose.config.yaml`.